Does a login server need its own separate connection stack? A developer on an escape room company's booking agent wonders this after learning that an IP allowlist keeps Anthropic's back end away from the token endpoint.

The existing MCP tunnel (a Claude Platform research preview) can carry that traffic. The proxy's `routes` map pairs names with upstream URLs, so the authorization server gets one more entry next to the MCP server:

```yaml
routes:
  mcp: http://your-mcp-server:8080
  auth: http://your-auth-server:8080
```

After editing `routes`, restart the proxy. On Compose, run `docker compose restart mcp-proxy`; on Helm, use `helm upgrade`. This route is the first of three steps. The authorization server's discovery metadata and the MCP server's protected-resource response still have to reference `https://auth.<tunnel-domain>`.